Olumide administers two Model Context Protocol (MCP) servers. One shows sales charts through interactive views, and the other depends on a particular add-on for signing in. An older client supports neither add-on, and he is unsure whether both servers should turn it away.

SEP-2133, the MCP extensions proposal created 2025-01-21, treats these two cases differently when it illustrates graceful degradation, its rule for when only one side supports an extension. A server offering UI-enhanced tools should still return meaningful text content to clients without the UI extension. Olumide's chart server should therefore answer with the figures as useful text. A server that requires a specific authentication extension MAY reject connections from clients that do not support it, so his second server is allowed to refuse the older client.

SEP-2133 records the accepted design; later changes appear in the current MCP specification.